**Chat, Claude Cowork, and Claude Code in one desktop app through a cloud provider**

An organization that reaches Claude through AWS, Google Cloud, or Microsoft Foundry and wants chat, Claude Cowork, and Claude Code together can get them in one place: the full Claude Desktop app. Anthropic announced this on June 22, 2026, with beta status. The release applies to organizations that use Claude Desktop through any of those providers, and it added chat to an app that also includes Claude Cowork and Claude Code.